**So I've got my endpoint catching Zoom webhook events, which is exciting! Apart from processing the events, is there anything else the handler is supposed to do?**

There are two more jobs, according to the REST API troubleshooting guide (`common-issues.md`) in the Zoom plugin from Anthropic's knowledge-work-plugins GitHub repository. The guide says that a Zoom webhook handler should verify signatures, and that it should handle `endpoint.url_validation`.

Verifying a signature means checking the signature on an incoming request before trusting its contents. Handling `endpoint.url_validation` means that your code needs a path for it alongside the events you built the endpoint for. The guide lists both next to one other webhook rule: delivery is at-least-once, so handlers should be idempotent, giving the same result when an event repeats.